An engineering director at a payroll-calendar software vendor prefers to keep beta APIs out of anything that staff use daily. Her team wants to reach a private release-notes server from claude.ai and has noticed that the default certificate step touches one.

The feature in question is the Claude Enterprise MCP tunnel, which turns a private Model Context Protocol (MCP) server into a custom connector in claude.ai. By default, its `setup` component creates a certificate authority (CA) and a server certificate for the `mcp-proxy` container, and it uses the tunnel certificate API, which is in beta.

The alternative is to use the company's own certificates, the one case where `setup` doesn't use that API. The CA and the server certificate must satisfy the tunnel's certificate requirements, so the team should check those rules before issuing anything. It should also track the certificates' expiry dates.